**How does the setup step of a Claude Platform MCP tunnel authenticate? Mine fails and I don't know what to inspect.**

The setup component, which is a Job on Helm and the `setup` service on Docker Compose, authenticates to the Tunnels API by exchanging an OIDC JWT through your federation rule. When that exchange fails, the possible causes are the ones found in Workload Identity Federation generally:

- subject
- audience
- issuer
- JWKS
- lifetime

The Workload Identity Federation guidance on troubleshooting a failed exchange therefore applies directly. On Helm, `kubectl logs job/mcp-tunnel-setup -n mcp-tunnel` shows the failed Job's logs. MCP tunnels are a research preview feature on Claude Platform.